**Q: I want a Claude Code teammate to rework our auth module, but I'd rather it think the job through before touching files. How do I make it plan first?**

Put the lead, meaning your main Claude Code session, in plan mode before the teammate exists. Agent teams are experimental and disabled by default, so first set `CLAUDE_CODE_EXPERIMENTAL_AGENT_TEAMS=1` in settings.json or your environment. Then start the lead with the `--permission-mode plan` flag and ask for the teammate in ordinary language:

```text
Spawn an architect teammate to refactor the authentication module.
```

Any teammate that Claude spawns while the lead is in plan mode starts in plan mode too, and it stays there until its plan is ready. This approach is meant for complex or risky tasks, and an authentication refactor is a good example of one.